**Q: I'm mocking HTTP calls in tests and set up a PATCH handler for user profile updates, but it never fires. What does the Anthropic TypeScript SDK actually send?**

`client.userProfiles.update` sends a POST, not a PATCH or PUT, to /v1/user_profiles/{user_profile_id}. Here is every method directly on `client.userProfiles`, for your mocks:

```
client.userProfiles.create({ ...params }) -> UserProfile
// POST /v1/user_profiles
client.userProfiles.retrieve(userProfileID, { ...params }) -> UserProfile
// GET /v1/user_profiles/{user_profile_id}
client.userProfiles.update(userProfileID, { ...params }) -> UserProfile
// POST /v1/user_profiles/{user_profile_id}
client.userProfiles.list({ ...params }) -> UserProfilesPageCursor
// GET /v1/user_profiles
client.userProfiles.delete(userProfileID, { ...params }) -> DeletedUserProfile
// DELETE /v1/user_profiles/{user_profile_id}
```

Since `create` and `update` are both POST requests, tell them apart by whether the path ends in a profile ID. `create`, `retrieve` and `update` all return a `UserProfile`.